**Q: With Outcomes in Claude Managed Agents, which model does the grading, and do I have to relay its complaints to my agent myself?**

The grader uses the same model and the same tools as the writer agent, so a writer on `claude-sonnet-5-5` with `web_fetch` gets a grader on `claude-sonnet-5-5` with `web_fetch`. After each writer turn, the platform spins up a fresh, stateless grader, gives it your rubric and lets it inspect the artifact. The grader returns a verdict for each criterion. You don't relay anything: if any criterion fails, the grader's explanation goes straight back to the writer for the next revision. The events that drive Outcomes are part of the Managed Agents beta.